"State this to every agent word for word" is a system prompt line for Claude Managed Agents (beta) that pushes a rule into all the agents of a dynamic workflow. The workflow, written by the agent, contains the prompts for those agents, so the line is attached to the rule in the agent's `system` prompt:

```text
Quote the file name for each finding. State this to every agent word for word.
```

Afterward, searching the workflow for the rule's words confirms whether it was passed on. Getting the workflow requires asking the agent, which is a paid turn.